**Multiple image parts in one message**

Multiple image parts can be placed in a single user message to Claude on Amazon Bedrock, where an image part is the message part that carries one image. With several images in front of it, Claude can analyze how they relate, compare them, or answer a question that depends on more than one visual input. The Claude Academy course "Claude with Amazon Bedrock" illustrates this with two image parts followed by the text "Is there a common theme between both images?", which Claude answers in text.